MCP Tunnels (private beta), which connects Claude to private MCP servers, needs three outbound network paths. One-time setup reaches `api.anthropic.com:443` to provision the tunnel. cloudflared, Cloudflare's tunnel agent, reaches the Cloudflare edge on port 7844 TCP/UDP (`198.41.192.0/19`, `2606:4700:a0::/44`) for the tunnel connection. The Anthropic-provided MCP Gateway reaches the customer's MCP servers for upstream traffic. Cloudflare's tunnel firewall documentation is the authoritative IP list. Helm users can enforce this egress restriction by enabling the chart's `networkPolicy` value.